Aiko built a mod for Claude Code that is meant to show a small picture. She does all her work inside tmux, and there she saw only the picture's text description where the picture should have been.

Claude Code 2.1.310 improved this. A mod's `Image` now draws inside tmux, where it had shown only its `alt` text. The changelog attaches conditions. In tmux, both `allow-passthrough` and `focus-events` are on. The terminals it names are kitty, Ghostty, and iTerm2 3.5+, with fullscreen rendering.

Aiko uses Ghostty, which is on the list. She updates to 2.1.310, confirms that `allow-passthrough` and `focus-events` are on in tmux, and uses fullscreen rendering. A teammate on iTerm2 should also check that the version is 3.5 or later.